**Sample message: inviting a customer to apply to Anthropic for ZDR**

A Claude Platform vendor can adapt the message below if Anthropic told it that its customers ("end customers") apply directly for zero data retention (ZDR) on Covered Models. It should go only to customers who need ZDR and are likely to qualify. A company that buys API access from the vendor (a `passthrough` user profile) can't get ZDR this way and shouldn't receive it.

> Thank you for asking about ZDR. The decision belongs to Anthropic, and you apply to Anthropic yourselves.
>
> **Check the conditions.** The application is meant for established companies that Anthropic can verify from public records, that have a direct agreement with us, and that use our product for their own internal business use.
>
> **Prepare.** Read the guide "Apply from a vendor's link" and gather what the application asks for. Tell us when you're ready, and we'll create your enrollment link.
>
> **Pick the applicant.** An admin of your Anthropic organization has to apply; nobody else can. If you have no organization, the link lets you create one. If Anthropic has already approved you, link the user profile we made for you and don't apply a second time.
>
> **Find the form.** Start from our link. The application is in the Verification Portal at https://portal.anthropic.com, under **Programs**, and it's named Enterprise Frontier Safeguards. That is the right form even if ZDR is all you want.
>
> **Expect a wait.** Review can take several weeks, and we move your traffic only once you're approved.

If the customer wants Enterprise Frontier Safeguards itself in addition to ZDR, this message covers the ZDR half only. The vendor handles the other half through the separate process "Onboard a customer who applies to Anthropic".